**Seeing Claude's report in the run summary**

You may want to read the output of a scheduled report in the summary of the GitHub Actions run. Before enabling that, decide whether you trust every author of the commits and issues Claude will read, and remember that all viewers of the run can read what appears there. If you do trust those authors, the Claude Code GitHub Action input to add under `with:` is `display_report`.

```yaml
with:
  display_report: "true"
```